Priya's MCP server sails through load tests, yet it struggles when many separate clients are attached at once. She suspects state kept for each client, or a cap on connections.

Her tests can't show that, because by default all calls in an MCP Inspector load run share one connection and measure concurrent requests on a single session. `--load-connections <n>` opens `n` independent connections with the same transport, headers and OAuth. It reveals per-session state, session setup cost, connection limits and contention that appear only across sessions:

```bash
mcp-inspector --cli https://example.com/mcp --method tools/call --tool-name search \
  --tool-arg query=mcp --load --load-concurrency 50 --load-duration 30 \
  --load-connections 50
```

The flag works over HTTP and SSE only. Over stdio, each connection would spawn its own server process, testing `n` isolated servers instead of one server under `n` sessions, so more than one connection there exits `1` (`load_flag_conflict`).